Luis leads quality review at an insurance call center. He wants a tool that reads what agents wrote about customer interactions and fixes typos, and he asks whether it could also add or remove entries.

In the Zoom Contact Center API these entries are notes attached to engagements. The Zoom plugin's inventory in Anthropic's knowledge-work-plugins repository gives the Notes tag four operations:

```
GET   /contact_center/engagements/notes                          notes
GET   /contact_center/engagements/{engagementId}/notes           engagementNotes
GET   /contact_center/engagements/{engagementId}/notes/{noteId}  getNote
PATCH /contact_center/engagements/{engagementId}/notes/{noteId}  noteUpdate
```

The first lists notes, the second lists one engagement's notes, and the last two read and update a single note. That covers reading and fixing typos. The inventory lists no create or delete operation under this tag, so Luis finds nothing there for adding or removing.